Beatriz owns her travel agency's Claude Team plan. The service she is linking has some tools open to anyone, like a public timetable search, and others that require an account, like managing bookings. She wants agents to use the timetable search immediately.

The setting for this is "Sign in when needed." It applies when she adds a custom connector, which links Claude to a remote MCP (Model Context Protocol) server, and has chosen "OAuth" under Sign-in method. While adding the connector from Organization settings > Connectors, Beatriz opens the three-dot menu under Other options and turns on "Sign in when needed." With it on, tools that don't need an account work right away, which covers the timetable search.